A1 Lane's Claude marketplace listing names four additional services that the plugin connects "for posting from AI", beyond its main group of platforms such as YouTube and X. They are DEV, Slack, Tumblr and Pixelfed. The listing labels the DEV connection unofficial and marks both Slack and Pixelfed as limited. Tumblr carries no such label.